Occasional 404 errors puzzle the developer of a chess coaching app. Each one follows a streamed game analysis that arrived complete. The app uses message threads (beta, header `message-threads-2026-08-12`) on the Claude API to send only new messages, plus `fallbacks` so that a backup model can answer.

A thread keeps one model, so the API doesn't store a turn written by a fallback model. The player still receives the response as usual, but its `id` can't serve as `previous_message_id` in a continue request.

The app can detect this before sending the next turn. Look in `usage.iterations` for a `fallback_message` entry; on a stream, read it from the final `message_delta` event. When the entry is present, a fallback model wrote the analysis, and the next turn must be a new create request carrying the full conversation.